**Q: Which of these would be valid as the `name` of a custom Agent Skill for the Claude API: `q3-board-deck`, `Invoice Parser`, `anthropic-style-guide`?**

Only `q3-board-deck`. The `name` field sits in the YAML frontmatter at the top of the Skill's `SKILL.md` file, and it has to follow these rules:

- It has at most 64 characters.
- It uses only lowercase letters, numbers and hyphens.
- It contains no XML tags.
- It contains neither reserved word, `anthropic` or `claude`.

`Invoice Parser` fails on its capitals and its space, while `invoice-parser` would pass. `anthropic-style-guide` fails on the reserved word. For a friendlier label, set the optional `display_name` when you create the Skill. It can be up to 255 characters and derives from `name` when omitted.